For an example of a company's brand rules written down as a resource inside a Claude skill (a package of instructions, code and resources that Claude can load), Anthropic's claude-cookbooks repository on GitHub offers one built around the fictional Acme Corporation. Its topics are a quick reference card, color codes, templates for documents, accessibility, file naming, mistakes to avoid, rules by department, international formats, a version history and whom to contact. That document is the REFERENCE.md file of the applying-brand-guidelines custom skill, found under `skills/custom_skills/applying-brand-guidelines`.